Claude for Android, Anthropic's Claude app in the Play Store, supports Android 8.0 Oreo and above. Versions of Android older than 8.0 Oreo are unsupported. Running one of those older versions is one possible reason the app cannot be located in the Play Store, alongside an unsupported region or an unsupported device.